Finding everything held about one person means checking each place user data lives: the production database, logs, backups, third-party processors, a CRM such as Salesforce or HubSpot, support tickets in a tool like Zendesk, email marketing such as Marketo, and analytics such as Mixpanel or Amplitude. For deletion, processors may need notifying, while backups are usually exempt. A table with the columns "Queried?", "Data found?" and "What" captures the result per system. Claude fills it in from the systems list in the practice CLAUDE.md during Step 3 of `dsar-response`, the data subject request skill in Anthropic's privacy-legal plugin.